# Adjusting Claude Code settings from a phone or a script

Amara left a Claude Code session running on her desktop and is following it on the train through the Claude mobile app, connected by Remote Control. She wants to switch the model and assumes it has to wait until she's back at her desk.

It doesn't. The `key=value` form of `/config`, which sets a setting directly, works from the Claude mobile app via Remote Control:

```
/config model=sonnet
```

The same form also works in non-interactive mode (`-p`), so her scripted runs can use it too.

There is an exception. `/config key=value` can't turn on a setting that needs her confirmation in the Settings panel. `autoContinueAtUsageLimit` is one example: to enable it, Amara has to confirm in the panel, which plain `/config` opens. Running `/config --help` lists the keys that the command accepts.